**Typing the `tool_use` block for calls made from code**

*Terse:* Defining a data class for script-issued tool calls. Fields?

*Answer:* On the Claude API, programmatic tool calling (code execution `code_execution_20260120` or later) emits this when Claude's code calls one of your tools:

```json
{
  "type": "tool_use",
  "id": "toolu_abc123",
  "name": "query_database",
  "input": { "sql": "<sql>" },
  "caller": {
    "type": "code_execution_20260120",
    "tool_id": "srvtoolu_xyz789"
  }
}
```

The block's own `id` is a `toolu_...` value, next to the tool's `name` and its `input`. The nested `caller` object has two fields. Its `type` gives the code execution tool version, and its `tool_id` holds the `srvtoolu_...` ID of the code execution call that made the request.